A telescope-control program for an amateur observatory is written in Rust, and its author wants Claude Opus 4.6 on Amazon Bedrock to turn each night's session data into an observing report. The project has no Anthropic dependency yet.

Setup takes two commands, one for Anthropic's Rust SDK with the `bedrock` feature and one for `tokio`:

```bash
cargo add anthropic --features bedrock
cargo add tokio --features macros,rt-multi-thread
```

One more step follows because of the model choice. Claude models numbered 4.6 or lower don't support API version `2026-10-21` on Bedrock, and requests that send it can return a 400 error. In languages such as Python the remedy is an earlier SDK version, but Rust has no release from before `2026-10-21`. The author instead sets the client's `anthropic-version` header to `bedrock-2023-05-31`, which is how the Rust SDK calls these models.